`evaluation.type` on a Claude Managed Agents (beta) tool use event takes the name of the resolved policy. `{"type": "always_allow"}` accompanies a top-level `evaluated_permission` of `"allow"`, and `{"type": "always_ask"}` accompanies `"ask"`. The `auto` form nests its own `evaluated_permission` object, whose `type` repeats the top-level value, and adds a `reason_code` for `ask` and `deny` outcomes:

```json
{
  "evaluated_permission": "deny",
  "evaluation": {
    "type": "auto",
    "evaluated_permission": {"type": "deny", "reason_code": "high_risk"}
  }
}
```